A technical recruiter wants to hire someone who holds Anthropic's final badge for engineers who deploy its AI inside companies. She needs the badge's exact name, how it is earned, and when the first holders will appear.

The badge is Claude Frontier Deployed Engineer, the final badge of the Frontier Deployed Engineer Residency in Anthropic's Claude Frontier Academy. To earn it, residents are assessed on a final practical, which comes after a 12-week residency spent leading a Claude deployment at their own organization. Anthropic expects to award the first of these badges in early 2027, a date it gives as an expectation. The recruiter should not confuse it with Claude Resident Engineer, the first badge, which residents earn earlier by passing the graded scenario on the fourth day of the 4-day intensive.